**Claude Code's system prompt attribution block**

The attribution block is a short piece of content that Claude Code prepends to the system prompt. It holds the client name, the client version, and a fingerprint derived from the conversation. When the block reaches `api.anthropic.com` unchanged and as the first system block, that endpoint strips it before processing the request. As a result, the block has no effect on first-party prompt caching.